**Surely denied calls never reach my client?**

*My Claude Managed Agents dispatcher in Python calls the matching function as soon as it sees `agent.custom_tool_use`. I figured anything on the stream had already been cleared.*

Seeing the event doesn't mean that the call is cleared. Read `event.evaluated_permission` before you execute anything. Only `"allow"` lets you run the tool right away. With `"ask"`, you get a decision, send it as a `user.tool_confirmation`, and run the tool only after approval. A denied call must never run, and it needs no reply from you because the server answers it.

Your current dispatcher would skip approvals and execute denied calls. Permission policies on custom tools arrived in `anthropic` 2.19.0. If you switch to the SDK's session tool runner, use the latest SDK, since an older runner can run a denied call.